**The `terminated` status of a Managed Agents session**

`terminated` marks a Claude Managed Agents session that has ended, and it has two possible causes: an unrecoverable error, or the session being archived. Successful completion is not among them. When the agent completes its work, the session goes to `idle`, the status for an agent waiting for input. Managed Agents is in beta under the header `managed-agents-2026-04-01`.